If you want the Manual permission mode while chatting with Claude Code from claude.ai or the Claude mobile app, a cloud session won't provide it, because its choices are Accept edits, Plan, and Auto. The full set of modes is available in a local terminal session. From the browser or phone, Manual appears next to Accept edits, Plan, and Auto when the code runs on your own machine in a local session with Remote Control.